**Q: From skimming the repo, it looks like Brand Voice has three skills, all built the same way with a main file plus reference docs. Have I got that right?**

Yes. Tribe AI's Brand Voice plugin for Claude Cowork has three skills, the components that supply domain knowledge and orchestrate workflows. Each one has its own folder under `skills/`, containing a `SKILL.md` and a `references/` folder. The `discover-brand` skill covers discovery orchestration, `brand-voice-enforcement` covers enforcement orchestration, and `guideline-generation` covers generation orchestration. Two of those folder names differ from the related slash commands, which are `/brand-voice:enforce-voice` and `/brand-voice:generate-guidelines`.